A phrase like "hope this finds you well," "circle back" or "reach out to see if" instantly gives away that someone else wrote a message, provided the supposed author has never once used it. For that reason Anthropic's Small Business plugin ranks what an owner leaves out above every other trait of their voice. Its shared `voice-profile.md` calls these words and structures, missing from all of the owner's samples, the never-dos.